Cutting the sub-processor notice position from 30 days to 14 in Anthropic's claude-for-legal privacy plugin makes `/dpa-review` treat any period under 14 days as a deviation, while data processing agreements (DPAs) already logged stay as they are. Likewise, putting a new exemption for data subject access requests (DSARs) into the playbook leads `/dsar-response` to raise it during the assessment step, where the facts match. Both cases are examples of downstream effects given in the privacy-legal plugin's `/privacy-legal:customize` skill.